**Picking a model string for a long research agent**

A research or coding agent that runs for a long time on Claude Fable 5 gained a successor model on September 1, 2026. That model is Claude Fable 5.1, and the ID to request is `claude-fable-5-1`. Participants in Project Glasswing got a second model that day, Claude Mythos 5.1, under the ID `claude-mythos-5-1`. Before choosing either one, note the retention rule that Claude Fable 5 also has: data retention of 30 days is required, and only express authorization from Anthropic makes zero data retention available.